# Installation, Updates and Login in Claude Code

Although the Claude Code Troubleshooting Guide centers on telemetry and return-on-investment (ROI) measurement, it also covers installation, authentication, performance and metric collection. The guide is the file `troubleshooting.md` in Anthropic's GitHub repository `anthropics/claude-code-monitoring-guide`. Three of its entries deal with getting Claude Code installed, updated and signed in.

On Linux, `npm install -g` can fail with permission errors. The guide's remedy is an npm prefix, the directory used for global packages, that the user can write to. The procedure records the existing global packages, creates `~/.npm-global`, points npm at it, adds its `bin` folder to PATH and installs Claude Code:

```bash
# Save existing global packages
npm list -g --depth=0 > ~/npm-global-packages.txt

# Create user directory for npm
mkdir -p ~/.npm-global
npm config set prefix ~/.npm-global

# Add to PATH (use ~/.zshrc for zsh)
echo 'export PATH=~/.npm-global/bin:$PATH' >> ~/.bashrc
source ~/.bashrc

# Install Claude Code
npm install -g @anthropic-ai/claude-code
```

The same permission fix is the first option when Claude Code cannot update automatically. The alternative is to disable the auto-updater with `export DISABLE_AUTOUPDATER=1`.

Authentication trouble appears as repeated prompts or login failures. The guide's first response is a clean logout and login: run `claude /logout`, close the terminal, open a new terminal and run `claude`. Should the issue persist, the next step clears the auth data and starts Claude Code again:

```bash
rm -rf ~/.config/claude-code/auth.json
claude
```